Lena maintains her team's Claude Code plugins and reviews each one before others install it. A colleague submitted the `hello-tabs` mod, a plugin that draws a pane, with a file at `hello-tabs/types/index.d.ts` that lists its session values. Lena wants an automatic check that the code matches that list, and nothing in the plugin refers to the file yet.

The file declares the mod's `$.state` values, the reactive values that last for a session. To let `claude plugin validate` check the code against it, the manifest at `.claude-plugin/plugin.json` needs a `types` field with the file's path:

```json
{
  "name": "hello-tabs",
  "version": "0.1.0",
  "description": "Opens a pane with two tabs and a counter",
  "author": { "name": "Your Name" },
  "types": "./types/index.d.ts"
}
```

With the field in place, validation fails on an undeclared value with an error such as `hello-tabs.count is not declared`.